An operations manager at a freight company wants to read how a dispatcher's Cowork session produced last week's route report, so that the team can repeat the approach. So far he has asked the dispatcher to paste the conversation into an email, and pieces go missing. The Compliance API fits this need, because it retrieves the transcripts of Cowork sessions on request.

Transcript retrieval requires an Enterprise plan. It is separate from Cowork monitoring, which exports events about prompts, responses, API requests, tool usage, and errors to an OpenTelemetry collector and is available on both Team and Enterprise plans. His company is on Enterprise, so he asks its administrator to follow "Retrieve session transcripts" in the Compliance API documentation. A company on a Team plan could set up monitoring but would not meet the plan requirement for retrieving transcripts.